**`product` values and the `null` user profile row**

`product` is a second grouping for a usage report from the Usage and Cost Analytics API (beta) that is already grouped with `group_by[]=user_profile_id`. It matters because the row whose `user_profile_id` is `null` mixes two things: requests that named no end customer's user profile, and usage that isn't a request, such as code execution container time. Group by `product` too, then ignore every row whose `product` is `null`. This measurement is available on the Claude API and Claude Models on Google Cloud (Anthropic managed).